**Q: Searched "Claude Code" in my editor's extensions. Not listed. Manual install possible?**

It is. When the Claude Code VS Code extension doesn't show up in your editor's extension search, install it from a downloaded `.vsix` file:

1. Go to the extension's page on Open VSX: https://open-vsx.org/extension/Anthropic/claude-code
2. Download the `.vsix` file for your platform. Check that it matches the platform you're on before downloading.
3. Open the Command Palette, the editor's searchable command list, with `Cmd+Shift+P` (Mac) or `Ctrl+Shift+P` (Windows/Linux).
4. Run **Extensions: Install from VSIX** to install the file you downloaded.